Tidying up the automation files, a DevOps contractor notices that some jobs run on an unusual machine type and considers moving them all to one standard runner for consistency. In the anthropics/claude-agent-sdk-python repository that change would remove a security protection.

Jobs there that call Claude are set up with this line:

```yaml
runs-on: ubuntu-24.04-firewall
```

That label selects a GitHub-hosted runner that filters the job's outbound network traffic. The repository's CLAUDE.md file calls this the egress-firewall runner, egress meaning traffic leaving the machine, and lists it as the first of three protections for GitHub Actions jobs that call Claude. The rule is stated directly: "Do not move a job that calls Claude to another runner." The contractor therefore leaves `runs-on: ubuntu-24.04-firewall` in place on every job that calls Claude.